Removing the same resource twice does no harm in the Claude Tag API, a beta restricted to Claude Enterprise organizations, because the second `DELETE` finds nothing left to remove. A credential's ID can stop resolving even though your code never deleted it, which happens after a person replaces that credential's secret in claude.ai. Both situations show up as the same status, `404`.